**Claude chat takes four elicitation requests per result and nine rounds per tool call, so I can ask 36 things in one call, right?**

No, a third limit caps the total. In a Claude chat conversation on Model Context Protocol (MCP) specification version 2026-07-28, keep to 10 elicitation requests in one tool call, added up across every round. An elicitation request is a form or link that your remote server sends to get input from the person, and a round is an `input_required` result together with the call that answers it.

After the tenth request, Claude can cancel further ones without showing them to the person. When your server receives `cancel`, return an ordinary result explaining that the request wasn't answered.